**I own an organization in Claude for Government. That makes me a tenant administrator too, doesn't it?**

No. In Claude for Government, being a tenant administrator is separate from the role you hold inside an organization. The tenant is your agency's overall deployment and is managed by a short list of tenant administrators, while each organization within it has its own owners. The difference shows in the portal: organization owners can reach the Organization admin and Account views, but the Tenant view is for tenant administrators, who can reach the Organization admin view as well.